How does an agent in Claude Managed Agents keep its built-in tools on while `web_fetch` and `web_search` stay off? The `agent_toolset_20260401` entry in the agent's `tools` list has two levels of settings. Toolset-wide behavior, for example `{"enabled": True, "permission_policy": {"type": "auto"}}` in Python, goes in `default_config`. Settings for individual tools, such as `{"name": "web_fetch", "enabled": False}` and `{"name": "web_search", "enabled": False}`, are listed by tool name in `configs`.